**Q: Some of our developers have local MCP servers configured. Does our launcher's sandbox cover them, and if not, can I switch off only the ones outside it?**

Users' local MCP servers are among the tools that Claude Desktop on 3P runs itself, outside the corporate launcher and the sandbox it applies on macOS. Your sandbox therefore doesn't confine them.

Setting `isLocalDevMcpEnabled` to `false` turns them off:

```json
"isLocalDevMcpEnabled": false
```

That setting isn't limited to servers outside the sandbox. It stops local servers inside your sandbox as well, so developers who use a local MCP server within the sandbox lose it too.